Claude in Chrome gives a report after organizing a Google Drive. The report says what it organized, what it moved, and what needs the user's decision before it goes further. Items left for the user can include sets of duplicate files, old files worth considering for an archive, and files that the browser extension could not categorize, such as a blank document or a scan whose content it could not determine.